Adaeze, a QA engineer moving into development, has unzipped `cli_project.zip`, the starter for the Model Context Protocol (MCP) chatbot in Claude Academy's course "Building with the Claude API". The folder is open in her editor, and she wants to know what to do before writing any code.

Setup takes three steps, and the README in the project carries the setup instructions. First, she adds her Anthropic API key to the `.env` file. Second, she installs the dependencies with either UV, which is the recommended option, or pip. Third, she runs the starter application to verify that everything works:

```bash
# If using UV (recommended)
uv run main.py

# If using standard Python
python main.py
```

A chat prompt appears when the application starts successfully.